Inference hooks and the Compliance API, both features for Claude Enterprise organizations, send their calls in opposite directions. With Inference hooks, Anthropic is the caller: it sends an HTTPS `POST` carrying the conversation transcript to the organization's AI security server, a service operated by the organization or its security vendor, and waits for an allow or deny verdict. With the Compliance API, the organization is the caller: it sends requests to Anthropic's API to retrieve records for audit and export.